**`isReadOnly` in a `tool.check` matcher**

`isReadOnly: true` in a matcher, the filter object passed to `on`, limits a Claude Code mod's `tool.check` hook to read-only calls:

```javascript
on('tool.check', { tool: 'Bash', isReadOnly: true }, hook)
```

The opposite value doesn't work. With `isReadOnly: false` in the matcher, the hook never runs. Calls that aren't read-only are handled by testing `e.isReadOnly` inside the hook body. The field requires Claude Code v2.1.304 or later.